Over 1 million returns is the filing volume that a Claude marketplace listing credits to the tax engine behind one of its plugins. The engine belongs to Aiwyn, and the listing making the claim is the one for Aiwyn Tax (formerly Column Tax), a plugin whose purpose is to give users an estimate of their federal and state taxes.